**I'm pretty new to Zoom Apps. Once my app is in Layers mode, am I right that I can put name tags or confetti over the video with an ordinary HTML canvas?**

Yes, that is how the Layers API example in the Zoom plugin's in-meeting apps guide (anthropics/knowledge-work-plugins) does it. The app gets a 2D context with `canvas.getContext('2d')` and draws on the video layer through it. A name label is a semi-transparent black box from `fillRect` with white text from `fillText`. The guide also names confetti, borders and icons as effects that overlay on top of the video.

```javascript
const canvas = document.getElementById('layers-canvas');
const ctx = canvas.getContext('2d');

function drawNameLabel(participant, x, y) {
  ctx.fillStyle = 'rgba(0, 0, 0, 0.7)';
  ctx.fillRect(x, y - 25, 150, 25);
  ctx.fillStyle = 'white';
  ctx.font = '14px Arial';
  ctx.fillText(participant.name, x + 5, y - 8);
}
```